Three situations can follow an admin sign-in with `ant auth login --profile admin --scope org:admin`, which leaves `admin` active when Terraform's Managed Agents work on the Claude API needs a workspace login. If a workspace profile carried the `*` in `ant profile list` beforehand, `ant profile activate <profile>` brings it back. If nothing was marked, or `admin` was, the same command activates a different workspace login. If there is no workspace login at all, `ant auth login --profile default` supplies one for the beta `anthropics/anthropic` provider.